Why does Anthropic appear twice in the policy? The developer of a beekeeping logbook assistant, documenting his AWS key for teammates, suspects a copy-paste duplicate.

Both entries belong. For customer-managed encryption keys (CMEK), which let Claude use your own AWS KMS key, one Anthropic role gets two different grants:

```json
{
  "Sid": "AllowAnthropicCMEKCrypto",
  "Effect": "Allow",
  "Principal": {
    "AWS": "arn:aws:iam::915198916910:role/anthropic-cmek-client-us"
  },
  "Action": ["kms:Encrypt", "kms:Decrypt"],
  "Resource": "*",
  "Condition": {
    "StringEquals": {
      "kms:EncryptionContext:anthropic:org_uuid": ["<ORGANIZATION_UUID>"]
    }
  }
},
{
  "Sid": "AllowAnthropicCMEKDescribe",
  "Effect": "Allow",
  "Principal": {
    "AWS": "arn:aws:iam::915198916910:role/anthropic-cmek-client-us"
  },
  "Action": "kms:DescribeKey",
  "Resource": "*"
}
```

`AllowAnthropicCMEKCrypto` permits encrypting and decrypting only when the encryption context carries the organization's UUID, meaning the Anthropic organization ID without `org_`. `AllowAnthropicCMEKDescribe` permits `kms:DescribeKey` and has no condition attached. His notes can list three actions in total: two that are conditional and one that is not.